**Q: I've heard that a finished session in the long-horizon coding agent demo leaves a state file behind that the next container can still see. True?**

A: It is true, according to LEARNINGS.md in the archived repository anthropics/riv2025-long-horizon-coding-agent-demo. When a session completes normally, `claude_code.py` signals completion by writing `desired_state: "pause"` to `generated-app/agent_state.json` on EFS, the Amazon Elastic File System storage behind the workspace. Two things keep that file alive. First, EFS (`/app/workspace/agent-runtime`) persists across container restarts, so a new container sees the old contents. Second, `git pull` does not remove untracked files, so updating the cloned repo leaves it in place. The "pause" value from the earlier session is therefore still on disk as the next one begins.